`/research-equity`, one of eight commands in the LSEG Financial Analytics Plugin, generates an equity research snapshot. The snapshot brings together consensus estimates, fundamentals and price performance. Its companion in the plugin is the `equity-research` skill, whose domain knowledge spans IBES consensus interpretation, fundamental analysis and valuation metrics. The plugin is partner-built and kept in Anthropic's anthropics/financial-services GitHub repository.